Before she recommends a plugin to her consulting team, an operations lead wants to know what it actually contains. She is looking at Meeting Memory by Grain in the Claude marketplace, which works from Grain meeting recordings. Its "What's included" list has six components:

- `follow-up` drafts sendable work product from meetings.
- `heads-up` surfaces meeting history when the user's work names a person, company, account or project.
- `prep-me` prepares the user for an upcoming conversation.
- `what-did-we-say` answers from the meeting record with cited evidence.
- `what-do-i-owe` recovers open commitments.
- `where-things-stand` reconstructs current state over time.

With these six names she can match the plugin against her team's habits, such as drafting recaps or catching up on a client.